An event-ticketing company wants an internal dashboard showing what has happened across its Claude Console organization. The developer's other automation already runs on short-lived tokens with the `org:admin` scope, so he tries one for the dashboard. It manages workspaces fine but can't read the activity events.

Those events come from the Activity Feed, the part of the Compliance API that provides organization-wide activity events. Of the two admin credentials for a Claude Console organization, only a Console Admin API key reads the feed. A token with the `org:admin` scope doesn't.

The dashboard needs a Console Admin API key, a stored secret that belongs to the organization. An admin first confirms that the Compliance API is enabled, since a key created earlier can't read the feed, and then creates the key at `platform.claude.com/keys/admin-keys`.